After uninstalling the Helm release that linked Claude to a warehouse robotics dashboard, an engineer copies a cleanup command from old notes. The team has since replaced its connect token, so the names may be stale.

A Helm install of a Claude Enterprise MCP tunnel can have these Kubernetes Secrets:

- `mcp-tunnel`: certificate authority (CA) and server certificate, stored by setup
- `tunnel-connect`: connect token
- `tunnel-setup`: setup token
- `tunnel-ca`: your own CA
- `tunnel-tls`: your own server certificate

A name changes when you replace a connect token or your own CA, so list what exists first. Find the `mcp-tunnel` Secret and each one you created for a token, CA or certificate, then edit the delete command to name each one found:

```bash
kubectl -n mcp-tunnel get secrets
kubectl -n mcp-tunnel delete secret mcp-tunnel tunnel-connect
```

Run these against the departing install only, with its own cluster context and name.